`/privacy-legal:pia-generation` is the command that runs the Privacy Impact Assessment skill in the privacy-legal plugin of anthropics/claude-for-legal. Its argument hint is `[feature name or description]`, as in this call:

```
/privacy-legal:pia-generation "Location sharing feature"
```

The command can instead be followed by a link to a PRD (product requirements document). In that case the skill's intake step, which asks the product-team questions, can pull from the PRD.

```
/privacy-legal:pia-generation
PRD: [Drive link]
```